`max_iterations` bounds the whole loop of the Claude SDK tool runner, the beta helper that keeps calling the Claude API and executing tools until Claude stops requesting them. Control is also available one turn at a time: the runner supports per-turn retries and parameter changes. For example, you can raise `max_tokens` and re-run a turn that was truncated.